**Reusing the bucket's encryption key as the CMEK**

*From an infrastructure lead: I already made a key when I set up our bucket for customer-owned storage. Fewer keys means less to manage, so I plan to attach that same one to the Claude Platform workspace as our customer-managed key. Fine?*

No, don't use one key for both jobs. A workspace that combines customer-owned storage with a customer-managed key has two separate keys:

| Key | Created | Job |
| --- | --- | --- |
| Bucket's key | With the bucket, when you create the bucket and roles | Encrypts the bucket |
| Customer-managed key | In AWS KMS, Google Cloud KMS, or Azure Key Vault | Encrypts your data |

Only the second one is attached to the workspace, so create a new key for that purpose.